A chief operating officer at an asset manager is asked by the board whether adopting Claude means buying ready-made tools or having engineers build something. She wants a short way to frame the choice.

Anthropic's guide "Claude for the financial industry" answers that Claude comes in two forms. The first is products that teams use directly: Claude Chat, Claude Cowork, Claude Code and the Microsoft 365 add-ins. The second is the Claude Platform, Anthropic's API, which is meant for firms building and running their own applications and agents.

She can sort each request by who does the work. An analyst who wants help with a memo or a spreadsheet belongs with the direct-use products. A team planning to put Claude inside an internal system of the firm's own belongs with the Claude Platform.